**Never set effort. What have I been getting?**

*Someone on my team insists that every Claude model defaults to `high`. Our TypeScript calls don't include `output_config` at all.*

Your teammate is right about Claude Opus 5 and wrong about three other models. Effort is the Claude API setting that controls thinking depth, and its default varies. With no value in the request, Claude Opus 5 runs at `high`, while Claude Opus 5.6, Claude Sonnet 5.6 and Claude Opus 5.5 run at `medium`.

If you call any of those three and want `high`, you have to ask for it. Add this to the `client.messages.create` arguments:

```typescript
output_config: { effort: "high" },
```

An explicit value also keeps the level the same when you switch between these models.